Fatima must write a design note explaining why her team will let Zoom draw the video in their Windows sales-demo app, and what they give up by doing so.

The Zoom plugin's Windows Video SDK page covers both sides for the Canvas API, the path where the Zoom Video SDK renders into the app's window. It credits Canvas with the best quality through hardware-accelerated rendering, no artifacts, and simple code at 3 lines to subscribe. It also claims better performance, since no CPU-intensive YUV conversion is needed. The SDK scales automatically when the window is resized, and aspect ratio handling is built in.

The page names three drawbacks for her note. Canvas gives no access to raw frames, it can't apply custom effects, and it can't process video for AI/ML.